After finishing its channel allowlist, an insurance brokerage hears from an underwriter that her private chat with Claude in Slack seems unaffected. The developer rechecks his audit script for a bug and finds none.

The procedure for turning Claude Tag off by default (disabling **Enable Claude Tag in Slack** and clearing stored `enabled: true` values with the Claude Tag API, which is in beta for Claude Enterprise organizations only) reaches channels and group direct messages. One-to-one direct messages are outside it. Limiting those, or the shared channels of a Slack Enterprise Grid, is handled separately, under "Limit Claude Tag to specific channels" in the Claude Tag documentation: https://claude.com/docs/claude-tag/admins/restrict-access#limit-claude-tag-to-specific-channels. The developer should follow that guidance instead of extending his script.